**List price does not decide who waits**

A Claude model with a higher listed price is not postponed from latency screening for that reason. When there are more model, effort and thinking combinations than the screening run can hold, postponement follows measured cost per task and measured seconds per task, highest first, and every model keeps one entry at its defaults. The tasks used are a stratified sample that includes the hardest cases and is big enough to support the percentile being tracked. These rules define the quick first pass of a measured latency search.